**Q: I'm new to Claude Tag. With Federated agent access, which password or API key does Claude use to call our systems?**

It uses neither. When Claude Tag calls a system that you connected through Federated agent access, it proves who it is with a signed identity token instead of a stored credential. The token is a JSON Web Token (JWT), and it names two things: your organization and the agent making the request. The receiving side, whether that is a gateway you run, AWS, Google Cloud, or your authorization server, is configured to trust the right values in the token. One issuer serves every Claude Tag organization, so always check the token's subject (the `sub` claim) to confirm that it belongs to your organization.